**`prefix_mismatch_behavior` and production monitoring**

`thinking.block_binding.prefix_mismatch_behavior`, a Claude API setting sent with the beta header `thinking-binding-controls-2026-08-01`, shapes what you monitor once an app is live on a model with preserved thinking, such as `claude-sonnet-5-6`. Each 400 error saying a thinking block is "bound to a different conversation" should be logged and handled in code so the conversation carries on. Leaving the setting unset is the alternative; in that case, watch production traffic for failing thinking, meaning blocks that failed the prefix check, that reached Claude.